**Q: I'm nervous about letting an AI near my customers. If I run marketing-monday, could it answer a bad review, message old customers, or cut my prices because a rival did?**

The marketing-monday skill in Anthropic's Small Business plugin sets approval gates, limits that it says must hold, covering all three worries. A public review response cannot post until you approve that particular review's reply, so approval is given one review at a time. Win-back messages to customers who have gone quiet are never sent from this command; that job belongs to a separate command, `/reactivate`. On competitor intel, no pricing or campaign action is taken at all. Claude's instruction there is "Recommend and stop," which leaves a price move or a campaign as your decision.